**The inline tools beta and preserved thinking**

The inline tools beta of the Claude API, `inline-tools-2026-09-15`, matters on models with preserved thinking (Opus 5.5+, Claude Fable 5.2 and others), where each thinking block's `signature` records the set of `tools`. It offers an append-only form for tools learned mid-session, for changes to a tool that keeps its name, and for connectors that re-list their tools. Being a beta, its availability should be looked up on the platform pages first.